**Q: Foundry is Foundry, right? I assumed that if Claude Opus 5.6 has threshold compaction there, the hosting option makes no difference.**

The hosting option does matter. Threshold compaction, the Messages API beta that automatically summarizes older context at a token threshold, covers different models on Microsoft Foundry (hosted on Anthropic) and Microsoft Foundry (hosted on Azure). Claude Opus 5.6 is listed for Anthropic hosting only. The same goes for Claude Fable 5.2, Fable 5.1, Fable 5, Mythos 5.2, Mythos 5.1, Mythos 5, Opus 4.7, Opus 4.6 and Sonnet 4.6. The models listed under both hosting options are Claude Opus 5.5, Opus 5, Opus 4.8, Sonnet 5.6, Sonnet 5.5, Sonnet 5 and Haiku 5.5.